**Q: Someone on my team needs to run data exports and adjust retention in Claude Enterprise. Do I have to make them an Owner?**

No. Assign their group a custom role with the Privacy admin permission set to "Can manage," and set their member role to "Custom." Privacy opens the Data and privacy page in organization settings.

At View, it shows data retention settings, export configuration, sharing settings, geolocation settings, the US-only inference setting, and encryption-key status. At Manage, it allows editing retention periods, running data exports, changing sharing settings, and configuring geolocation, US-only inference, and encryption. Exports and retention changes both need Manage. Privacy doesn't cover sensitivity labels: connecting a Microsoft Entra tenant and choosing labels to block remain limited to Owners and Primary Owners.